**Finding out which tools Claude can read**

Before any incident history is mined, the team and Claude need an agreed list of the tools that Claude can actually read. Claude builds it by going through the channel's connections and probing every one for read access, then records the result in `STACK.md`. A person has to confirm this capability map, which ties capabilities like the pager or the log store to specific tools, for setup to continue. The step is Phase 0, named Discover, in Anthropic's On-Call Kit (repository anthropics/oncall-kit).